Leaving `thinking` out of a Claude API request does not produce a response without thinking on Claude Opus 5 or Claude Sonnet 5. Both fall back to adaptive thinking, which is also the default on Claude Sonnet 5.5. Developers on Opus 5 can raise effort as far as `max`, but the raw thinking tokens stay hidden at every level. Writing the Opus 5 default explicitly looks like this, and is equivalent to omitting it:

```
thinking: {type: "adaptive"}
```